**Q: What goes after `--aws-sigv4` when I curl Claude Platform on AWS? My guess was `bedrock` for the service.**

The service name is `aws-external-anthropic`. The flag signs the request with AWS SigV4, and its value has the form `aws:amz:<region>:<service>`. For an endpoint in `us-west-2`, that gives:

```text
aws:amz:us-west-2:aws-external-anthropic
```

The region here must equal the region in your endpoint URL, whose hostname follows `aws-external-anthropic.{region}.api.aws`. Get either the service name or the region wrong and Claude Platform on AWS returns a generic signature-rejection error that doesn't name the mismatch, so compare those two values whenever a signature is refused.